**Where a security team's Claude Code policy goes**

When a security team has a policy for how Claude Code is used, neither a developer's own settings nor a single repository's settings file is the right home for it. Personal files such as `~/.claude/settings.json` cover one user, and `.claude/settings.json` covers the people working in one repo. The level owned by the organization is called managed settings. An organization delivers them by way of MDM, through the admin console, or in a file named `managed-settings.json`.